After a product-description writer moved from an Azure VM to Container Apps, its request to `169.254.169.254` for an identity token stopped working, and the app could no longer reach the Claude API.

That address is the Azure Instance Metadata Service, which is unreachable on App Service, Functions and Container Apps. For Workload Identity Federation, which trades an Entra token for an Anthropic access token, these platforms serve the managed identity token at the URL in `IDENTITY_ENDPOINT`. In Python:

```python
import os
import requests

response = requests.get(
    os.environ["IDENTITY_ENDPOINT"],
    headers={"X-IDENTITY-HEADER": os.environ["IDENTITY_HEADER"]},
    params={"api-version": "2019-08-01", "resource": "api://<APP_ID>"},
    timeout=5,
)
response.raise_for_status()
token = response.json()["access_token"]
```

The header `X-IDENTITY-HEADER` carries the value of the `IDENTITY_HEADER` variable. `<APP_ID>` is the client ID of the app registration that represents the Claude API audience. The Entra token arrives in the response's `access_token` field.